**I've already written Terraform that reads `items.sources.model` from `anthropic_beta_claude_tag_slack_channels`. I'm assuming the reply mode entry is laid out the same way, so I can reuse the logic. Is that right?**

Yes. In that data source of the Anthropic Terraform provider, `items.sources.reply_mode` mirrors `items.sources.model`. It is a read-only object that identifies which settings level supplied a Slack channel's `reply_mode` value, and its nested attributes are the same six:

- `default`
- `slack_channel`
- `slack_default`
- `slack_grid_channel`
- `slack_parent_channel`
- `slack_workspace`

The only difference is the setting each object describes: one traces the channel's `model`, the other its `reply_mode`. Because the provider is beta pre-release software, later versions may bring breaking changes that require updates to your configuration.